`shared.source_a_rationale` is an example of a teacher-only key in the social studies `lesson.json` of Anthropic's `k12-lesson-plan-creation` skill (repository anthropics/k12-teacher-skills). It holds the one-sentence "Why this source" line for a historical source, and registering it this way means the line never renders on the student page. The Background-Knowledge Builder, the source-pairing rationale and the "Why chosen / Where to find it" notes likewise live only in the `lesson_plan` document, pulled in there through their teacher-only keys.